**Q: I want to tweak one property of a model that our self-hosted Managed Agents server already knows about. Do I have to redefine the whole model? And is adding a new model done somewhere else?**

Both jobs use the same setting, `models.settings`. A self-hosted Claude Managed Agents server ships with a built-in model catalog, and this setting holds your changes to it, keyed by model ID. Each entry either modifies a model that is already in the catalog or adds a new one.

For an existing model, list only the fields you want to change, such as `max_tokens`. Every field you omit keeps its built-in value.

The setting has no default and no environment variable, so it can only go in the server's YAML settings file.